A university's research computing office runs a Claude Enterprise plan and has set up Claude Code configurations for its faculty group and its staff group. A visiting researcher joins and hasn't been placed in either. The office manager, Lena, asks what rules his Claude Code will run under.

The answer depends on one configuration. With group-based Claude Code settings, members who are in no group get the Everyone else configuration if the organization has set one. If the organization hasn't set one, those members get no server-managed settings at all. The visiting researcher therefore either receives Everyone else or receives nothing server-managed. If Lena's office wants ungrouped members covered, it needs to set the Everyone else configuration alongside the configurations for its groups.